`caSecret` in Helm values, or `--ca-dir` on the Docker Compose `setup` service, marks a Claude Enterprise MCP tunnel deployed with a certificate authority (CA) and key that you supplied. Only such deployments should use the **Replace your own CA** procedure, because its steps put the CA key in the deployment. The setup component issues each server certificate for 90 days and refuses a CA that expires sooner, so finish the replacement more than 90 days before your CA's expiry date.